Instructions that you already have can become a reusable skill through a conversation, provided you are allowed to create skills in Claude for Government. Hand the instructions to Claude in Chat in Claude Desktop and request a file called `SKILL.md`. Windows users need Claude Desktop 4.16336.0 or later to save or update a skill by this route. When Claude displays the file in the conversation, choose **Save plugin** on it (**Save skill** on versions before 19.39161.0).